**Read the first word of the message before blaming the token**

When a retry that redeems a refusal's token fails with status 400, two parties could have objected: the token check or the fallback model validating the request. Since token errors are normally 400 `invalid_request_error` responses too, the start of the message is what separates them. Anything about the token in Claude's fallback credit beta (`fallback-credit-2026-07-01`) opens with `fallback_credit_token:`, and a 400 that opens differently came from the model's validation.